**`deployments/nightly.md`: the two halves of a deployment file**

`deployments/nightly.md` is an example of the file that `ant apply` (Anthropic's `ant` CLI, 2.18.0 or later) reads to define a Managed Agents deployment. Its frontmatter is the deployment create body. Its Markdown body is the message that starts each run. Resources managed by other files in the repo are referenced by path, relative to the deployment file, and `ant apply` fills in their IDs. These frontmatter lines show such references:

```yaml
agent: ../agents/summarizer.md
environment_id: ../environments/cloud.yaml
```